Chats listed by the Claude Compliance API arrive oldest first, sorted on whichever key the request chose in `order_by` (`created_at` unless set otherwise), with id settling any ties. That sorted array is the `data` field of the List chats response from `GET /v1/compliance/apps/chats`. Beside it sit three paging fields: the boolean `has_more`, which signals that further records may exist, and the two cursors `first_id` and `last_id`, which are strings or null.